The deploy for a community radio station's website has just finished in the background, and the developer holds a plain string, "Deployed to staging." What wrapper does that string need before the agent can receive it?

A client for async tools in Claude Managed Agents (beta, header `managed-agents-2026-04-01`) reports the outcome of a custom tool, one that its own code ran, with a `user.custom_tool_result` event of four fields. In the Python SDK:

```python
client.beta.sessions.events.send(
    session_id,
    events=[{
        "type": "user.custom_tool_result",
        "custom_tool_use_id": call_id,
        "content": [{"type": "text", "text": "Deployed to staging."}],
        "is_error": False,
    }],
)
```

`type` names the event. `custom_tool_use_id` holds the call's ID, taken from the `id` of the `agent.custom_tool_use` event. `content` is a list, here with a single text block around the string. `is_error` is false for a success and true when the tool failed.